A hobbyist's weather tool gets a request for the forecast in "Springfield" and needs to ask which one. He has written code to save the half-finished request somewhere until the answer arrives, then realizes that nothing has been computed yet that is worth saving.

In the vocabulary of Model Context Protocol (MCP) proposal SEP-2322, "Multi Round-Trip Requests" (created 2026-02-03, status Final), his tool is ephemeral. An ephemeral MCP tool accumulates no state on the server side. If the server needs more information to process the tool call, it can start from scratch once that information arrives. A weather app and accessing email are the proposal's examples. Ephemeral tools are the case that Multi Round-Trip Requests optimizes for, handling the follow-up question without storage shared across server instances. The current MCP specification holds the requirements he should implement.